**I learned that turning on Claude's thinking means picking a token budget. Is that still the only way, and does the budget come on top of `max_tokens`?**

It is not the only way, and it does not come on top. The Claude API's `thinking` parameter, which `POST /v1/messages/count_tokens` also accepts, has an adaptive mode in which Claude decides when and how much to think:

```json
{"thinking": {"type": "adaptive"}}
```

The mode you learned is manual extended thinking, `{"type": "enabled"}`, where you set a `budget_tokens` of at least 1,024:

```json
{"thinking": {"type": "enabled", "budget_tokens": 1024}}
```

Thinking tokens count toward your `max_tokens` limit. The model determines which `type` values are accepted and what happens when you omit `thinking`, so check the behavior of the specific model you call.